A dashboard that builds its content with JavaScript is currently out of reach for Claude Platform's web fetch tool, which lacks support for dynamically rendered sites. Such a page needs a real browser, and so does a task that involves clicking or completing a form. The approach is to have the application operate the browser and return screenshots or page text to Claude as tool results, using the client tool called browser use.